An on-call engineer at a travel booking site, Yusuf, sees several numbers attached to one group in his Terraform output. He needs to know which one counts requests and which one counts tokens.

Those numbers come from `items.limits` in the `anthropic_workspace_rate_limits` data source of the Anthropic Terraform provider (public beta). Each element has four read-only attributes: `type`, `value`, `org_limit` and `source`. The one that answers Yusuf's question is `type`, a String naming the limiter type, for example `requests_per_minute` or `input_tokens_per_minute_cache_aware`. The others give the workspace's value, the organization-level value for reference, and where the workspace's value comes from.

```hcl
data "anthropic_workspace_rate_limits" "booking" {
  workspace_id = var.workspace_id
}

output "limiter_types" {
  value = [
    for i in data.anthropic_workspace_rate_limits.booking.items :
    [for l in i.limits : l.type]
  ]
}
```